The `case "session.status_idle"` branch of a TypeScript custom tool loop for Claude Managed Agents (beta SDK namespace) is a conditional exit. It reads `event.stop_reason.type` and leaves the loop only when the value is something other than `"requires_action"`. That value means that the session is still waiting for the client, so quitting on it would abandon the session.

```typescript
loop: for await (const event of stream) {
  switch (event.type) {
    case "session.status_idle":
      if (event.stop_reason.type !== "requires_action") {
        break loop;
      }
      break;
  }
}
```

Here `stream` is the session's event stream, and `loop` is the label on the `for await` statement.